**Linked billing: eligibility and customer controls**

Linked billing, the Claude Platform beta in which customers pay for an app's Claude usage through their own Claude organization, works for customers whose organization pays Anthropic directly for API usage. The Claude Console gives those customers two controls over a linked app. They can set a spend cap for the app, and they can unlink it.